Two days after her company began asking staff for feedback inside Claude, Mei-Ling, who leads internal training, has two questions. Does she have to wait until the end to read anything? And if someone describes a clever use of Claude, can she find out who wrote it and invite that person to present?

In-app surveys for Claude Enterprise answer both. These surveys are short cards that ask members how Claude is helping them, and the responses appear as they arrive, so early answers can be read while others are still coming in. The responses also export as a CSV, a plain-text file of comma-separated values, and the export includes each person's email. With that file, Mei-Ling can match an answer to the email of the member who gave it.